**Does Jess Yan write a detailed spec before she has Claude build one of her custom agents?**

She doesn't. Yan, the Claude Managed Agents product manager, says she loads the Managed Agents skill in Claude Code and outlines a quick sketch of what she is looking for. By her account, Claude then builds the agent and explains its integration steps along the way, so she can easily shift direction as needed. She uses this process to spin up bespoke agents for any "job to be done," with examples that include adoption analytics, developer sentiment monitoring and demo building. She describes the method in her claude.com article "Product development in the agentic era."